# Claude Desktop 2.42304.0: continuing a turn while the app stays open

Claude Desktop 2.42304.0 or later can resume an interrupted turn in an SSH remote session as long as the app stays open, for example while the host restarts. When the Claude Code engine running on the host ends mid-turn, the app starts a fresh engine and tells Claude to continue. In this case it does not first look for commands that the previous engine left running. It gives up after three continues or after 24 hours.